The team behind a fitness-coaching app has frozen every request parameter, afraid that touching any of them would throw away everything the Claude API has cached. The rule is blocking product work.

It is stricter than necessary. Prompt caching has three tiers, following the order in which a prompt is rendered: the tools cache, the system cache and the messages cache. A change invalidates its own tier and the tiers below it, while those above survive.

In practice, editing message content or `tool_choice` costs only the messages cache. Rewriting the system prompt costs system and messages but leaves tools intact. Altering tool definitions or switching models costs all three. `thinking` and `effort` changes always invalidate messages, and their effect on the other two tiers depends on the model. The team can check which tier a planned change touches.